**Q: I just came across `geometry-estimate.md` in the claude-for-manufacturing plugin. What is it, and who uses it?**

It is a handoff contract: a file defining the shape of data that one skill emits and another consumes. It lives in the claude-for-manufacturing plugin in the anthropics/claude-plugins-official GitHub repository and is at contract version 1.

A geometry estimate can come from two producers. The `rfq-to-quote` skill emits one at its design step, which is step 7, or an estimator types one by hand. The consumer is the `quote-build` skill, which reads it at the hours step. The handoff belongs to Chain 1, RFQ to quote, and spans steps 7 to 9.